# How to Re-check a macOS Zoom Meeting SDK App After an SDK Upgrade

The Zoom plugin for Claude (`partner-built/zoom-plugin` in the `anthropics/knowledge-work-plugins` GitHub repository) includes a troubleshooting guide called "macOS Common Issues" for the Zoom Meeting SDK. It lists four kinds of trouble: join/start flow errors, delegate callback gaps, custom UI regressions and version drift. The last two contain the advice that bears on SDK versions, and the steps below arrange that advice as a checklist.

1. **Compare the API reference map.** Under version drift, meaning problems that come with changing SDK versions, the guide says to look for interfaces that have been renamed or are newly required.
2. **Re-run feature-level tests.** Four modules are named for retesting: breakout, share, annotation and AI companion.
3. **Re-check the custom UI's dependencies.** For an app with its own interface, the guide recommends looking again at rendering dependencies and feature-controller dependencies after SDK upgrades.
4. **Try the default UI if the custom one has regressed.** Verifying that the default UI still works is the guide's way to isolate issues in the custom layer.

The first two steps come from the version drift category and the last two from the custom UI regressions category. The numbering is a convenient working order; the guide itself lists these checks by category and does not prescribe a sequence across them.